Self-hosted environments in Claude Managed Agents rule out memory stores on two platforms. On Claude Platform on AWS, a session running on a self-hosted environment can't attach a store. On Claude Models on Google Cloud (Anthropic managed), stores aren't supported for such sessions. Memory stores are the beta feature that lets an agent keep preferences, conventions and domain context across sessions, and both platforms otherwise offer them for all models.